# Self-test: early 2026 releases of the Anthropic Ruby SDK

Decide whether each statement about the Anthropic Ruby SDK is true or false, then read the explanation.

**1. Fast mode for `claude-opus-4-6` shipped in the same release as Claude Opus 4.6.**
False. Claude Opus 4.6 and adaptive thinking came in 1.18.0 (2026-02-05), and fast mode was enabled in 1.19.0 (2026-02-07).

**2. `claude-sonnet-4-6` was added before `claude-mythos-preview`.**
True. The first was released in 1.20.0 (2026-02-17) and the second was added in 1.29.0 (2026-04-07).

**3. The thinking display setting was already generally available when adaptive thinking arrived.**
False. General availability for that setting came in 1.24.0 (2026-03-16), more than a month after 1.18.0.

**4. Clearing thinking in context management was a 2026 feature.**
False. The Ruby SDK added that ability in 1.13.0, on 2025-10-29.

**5. A project on 1.20.0 that calls Claude through Vertex can use the global region endpoint but lacks support for the US multi-region endpoint.**
True. The global region endpoint dated from 1.2.0 (2025-07-18), whereas US multi-region support waited until 1.28.0 (2026-04-03).

**6. Version 1.28.0 is enough for a codebase that needs both the Vertex US multi-region endpoint and, elsewhere, the `claude-mythos-preview` model.**
False. The endpoint was there in 1.28.0, but the model was added four days later, so 1.29.0 is the earliest release with both.